**Four mistakes when following workflow runs from a client**

Clients that follow dynamic workflow runs in Claude Managed Agents (beta) should avoid these errors:

- Sending the `user.message` before opening the event stream. The stream comes first.
- Dropping a run on `workflow_run.error`. A run begins at `workflow_run.created` and only `workflow_run.status_ended` closes it.
- Exiting on any idle. Valid exits are `session.status_idle` with `end_turn` and no open run, or `session.status_terminated`.
- Leaving `budget_reached` and `retries_exhausted` unhandled. The loop just keeps waiting at those idles unless the client's own code acts.

In the TypeScript SDK the correct order is:

```typescript
const stream = await client.beta.sessions.events.stream(session.id);
await client.beta.sessions.events.send(session.id, {
  events: [{ type: "user.message", content: [{ type: "text", text: task }] }],
});
```